When an MCP server lives in a private network and must be reachable from Anthropic's back end without an inbound firewall port, the Claude Platform feature that fits is MCP tunnels. Your network starts the connection outward, and Anthropic sends MCP requests over it once it is established. Access has to be requested first through the form at https://claude.com/form/mcp-tunnels, because the feature is a research preview.